`trigger_context` is one of the fields on a failed deployment run in Claude Managed Agents (beta); for a cron firing it holds `type: "schedule"` and `scheduled_at`. The object also has `type`, `id`, `deployment_id`, a null `session_id`, an `error` with `type` and `message`, the `agent` with `id` and `version`, and `created_at`.

```json
{
  "type": "deployment_run",
  "id": "drun_01abc124",
  "deployment_id": "depl_01xyz",
  "trigger_context": { "type": "schedule", "scheduled_at": "2026-05-09T00:00:00Z" },
  "session_id": null,
  "error": { "type": "environment_archived_error", "message": "environment `env_01abc` is archived" },
  "agent": { "type": "agent", "id": "agent_01ghi789", "version": 3 },
  "created_at": "2026-05-09T00:00:01Z"
}
```